**Questions and answers: agent infrastructure that gets reused**

Some components in Anthropic's article "Don't let infrastructure slow down your agent build" (Alexander Bricken, December 14, 2026) keep serving after their first purpose is met.

*Must the evaluation harness wait for real data?*
No. The harness runs test cases against the agent and scores the results, and Anthropic recommends building it on synthetic data in parallel with work on the rest of the stack.

*What does the harness do after launch?*
It can be reused as a regression test whenever the model, the prompt or a tool changes.

*Does an MCP gateway benefit only the agent it was built for?*
The article says otherwise. A gateway is one authenticated endpoint in front of a company's MCP servers, and the same one can serve every AI tool in the company, with Claude.ai given as an example. It is also the single point all tool calls cross, so calls and responses can be recorded there and added to logs and transcripts.

*Will a gateway make the agent perform better?*
It routes calls, but the tools behind it determine how well the agent works.

*What else can stored transcripts do besides support debugging?*
They enable a self-improving loop, which many of the agents Anthropic deploys use. A second agent reads across many transcripts to spot common failure modes and makes evals from the most important ones. It then hillclimbs, iterating against those evals by adjusting the first agent or its architecture.

*How can a team tell whether that loop produces real gains?*
Keep some evals out of it as a holdout set, so that improvement can be distinguished from overfitting. "Automating eval design and hillclimbing with Claude" shows how to set this up with Claude Code.